**A `.mcp.json` with no `mcpServers` key**

Some `.mcp.json` files put their MCP server entries at the top level, with no `mcpServers` key. From Claude Code version 2.1.327, such a file is not overwritten when a server is added at project scope, because the command halts when it meets that layout. The command that changed is this one:

```bash
claude mcp add --scope project
```